**Reading the time a Claude Code mod sees during a test**

A test may need to know what time a Claude Code mod gets when it calls `$.clock.now()`, for instance to compare it with a timestamp the mod saved. Once the test has created a mock clock with `const clock = mock.clock(on)` from the `claude-code/testing` kit, the mod's call resolves to the mock time, which starts at `0` unless another start is given. The test reads that same value with `clock.now()`.